Pet owners searching a veterinary clinic's advice library type "my dog won't stop scratching" and get nothing, because the matching article is titled "Skin allergies." The developer has been maintaining a synonym list by hand.

Semantic search fits this problem. It compares embeddings, which are numerical vectors that represent text and let code measure similarity of meaning. Anthropic has no embedding model of its own, and Voyage AI by MongoDB is one provider. Retrieval takes three steps: turn each article into a vector, turn the owner's query into a vector, and run a nearest neighbor search that selects the most relevant article by distance in the embedding space.

```python
import voyageai
import numpy as np

vo = voyageai.Client()
documents = ["Skin allergies in dogs", "Dental care for cats"]
query = "my dog won't stop scratching"

doc_embds = vo.embed(documents, model="voyage-4", input_type="document").embeddings
query_embd = vo.embed([query], model="voyage-4", input_type="query").embeddings[0]
print(documents[np.argmax(np.dot(doc_embds, query_embd))])
```